**I already hold a claimed session's ID and my list of tools. What's the smallest SDK piece that just runs the calls?**

Use the session tool runner: `client.beta.sessions.events.tool_runner()` in Python, `client.beta.sessions.events.toolRunner()` in TypeScript, or `client.Beta.Sessions.Events.NewToolRunner()` in Go. Given a session ID and a tool list, it runs tool calls for that single session.

It is one of three helpers that these SDKs offer for self-hosted Claude Managed Agents (beta). The poller, `work.poller()` (`new WorkPoller()` in TypeScript, `environments.NewWorkPoller()` in Go), covers the earlier step. It polls the work queue and gives you each claimed session to handle as you choose, such as by launching a sandbox. `EnvironmentWorker` takes on polling, setup, and tool runs end to end, and it fits most cases.